**Q: I added our Console organization to the trusted list and started a fresh Claude Code cloud session, but the call that fires my scheduled task still fails. Did I miss a step?**

No, that call isn't covered by the list. **Trusted organizations for sandboxes**, the list on the **Capabilities** page that allows API keys from named organizations, doesn't unblock scheduled task triggers. They stay blocked even for listed organizations.

Scheduled task triggers are among the calls blocked for other organizations' credentials, starting the week of December 14, 2026, in Anthropic-hosted Claude Code cloud sessions with **None** or **Limited** network access. Send them from outside the session instead, for example from your machine, CI, or your servers.